Outtake, an AI cybersecurity platform, unifies the full digital trust attack chain into a single defense, according to Anthropic's July 22, 2026 article about the company. The chain runs from weaponized public data, to impersonations used as lures, to exploited internal systems. The article contrasts Outtake with legacy security tooling, which guards only one slice at a time: threat intelligence tools monitor the public-data stage, brand protection tools watch for impersonations, and endpoint tools guard the internal systems.